**Q: We don't use MDM for Claude Desktop, just the Enterprise Admin Console. How can I tell whether the new device is in the right org after I copied a user's data over? Some chats didn't appear.**

Look in the app itself. In Claude Desktop on third-party (3P), the account menu at the bottom of the sidebar shows an organization name. On the new device, that name should be the one the old device showed. If it's a different name, fix that: look for a managed profile that keeps the device off the admin console and remove it. If no such profile exists, have the user pick your organization from the account menu. This check applies when chats, tasks, Code sessions, or projects are missing after a copy.